**The Zoom Meeting SDK signature**

A browser that joins a meeting through the Zoom Meeting SDK authenticates with an SDK signature. The partner-built Zoom plugin in anthropics/knowledge-work-plugins shows how to produce one in Pattern 3 of its guide "Retrieve Meeting Details and Subscribe to Events". In that example the signature is a JWT (JSON Web Token) created on the backend with the `jsrsasign` library.

```javascript
const KJUR = require('jsrsasign');

function generateSignature(meetingNumber, role) {
  const iat = Math.floor(Date.now() / 1000) - 30;
  const exp = iat + 60 * 60 * 2; // 2 hours

  const header = { alg: 'HS256', typ: 'JWT' };
  const payload = {
    sdkKey: process.env.ZOOM_SDK_KEY,
    mn: String(meetingNumber).replace(/\D/g, ''),
    role: parseInt(role, 10), // 0 = participant, 1 = host
    iat,
    exp,
    tokenExp: exp
  };

  return KJUR.jws.JWS.sign(
    'HS256',
    JSON.stringify(header),
    JSON.stringify(payload),
    process.env.ZOOM_SDK_SECRET
  );
}
```

The header names the algorithm `HS256` and the type `JWT`. The same algorithm name is the first argument to `KJUR.jws.JWS.sign`, and the last argument is the signing secret, read from the `ZOOM_SDK_SECRET` environment variable.

Six fields make up the payload. The value of `sdkKey` comes from a second environment variable, `ZOOM_SDK_KEY`. The meeting number goes into `mn` after `replace(/\D/g, '')` removes every non-digit character. An integer `role` states how the user joins, with 0 for a participant and 1 for a host.

The remaining three fields are times in Unix seconds. The example sets `iat` to the current time minus 30 seconds and places `exp` 2 hours (`60 * 60 * 2` seconds) after `iat`. The field `tokenExp` is not calculated separately and simply receives the value of `exp`.